Mandatory deny paths in Anthropic Sandbox Runtime (srt), the files and directories always blocked from writes, count toward bubblewrap's 9000-argument limit on Linux even though no configuration list contains them. A git repository directly inside a writable working directory uses four mounts: its hooks, its config, and the two directories above them. Some 730 repositories therefore reach the limit with nothing else added, and the error reports how many arguments belong to these paths. Running from a directory with fewer repositories, or naming fewer in `allowWrite`, lowers the count; reducing `mandatoryDenySearchDepth` leaves the deeper ones unprotected.